When Claude reasons internally before answering a Claude API request, that reasoning arrives as separate content. A Go program sees one or more `ThinkingBlock` entries first and the final `TextBlock` after them, so the answer is not the first item in the content list. In the Anthropic Go SDK, the setting that enables this reasoning sits on the request struct `anthropic.MessageNewParams`, and its name is `Thinking`.

```go
adaptive := anthropic.ThinkingConfigAdaptiveParam{Display: anthropic.ThinkingConfigAdaptiveDisplaySummarized}
// field of anthropic.MessageNewParams:
Thinking: anthropic.ThinkingConfigParamUnion{OfAdaptive: &adaptive},
```